Smoothed skin, studio lighting, extra perceived sharpness and missing phone-selfie tells all strip a UGC (user-generated-content) ad of the authenticity it depends on. The QuickDesign skill, part of the quickdesign plugin in anthropics/claude-plugins-community, attributes these effects to regeneration: its avatar reference reports that when an image is regenerated, the tendency to "improve" it in these ways belongs to the image model `nano-banana-2`.